**Q: Claude's answer got truncated, my C# loop updated the runner's parameters, and the loop still ended. Bug?**

That is the expected behavior. The C# SDK's tool runner (beta) keeps going only after three stop reasons: `tool_use`, `pause_turn` and `compaction`. After any other one, including `max_tokens` for a truncated response, it exits even if you called `SetParams()` or `PushMessages()` during that iteration.

Change state only on turns where the stop reason is `tool_use`, and guard the loop body accordingly:

```csharp
await foreach (var message in runner)
{
    if (message.StopReason != "tool_use")
    {
        continue;
    }
    // State changes go here.
}
```

On those turns, modifying state means that the runner skips its automatic append and doesn't run the tool calls, so push the assistant message and a tool result yourself.